**`--protection-level=hsm` in Claude CMEK**

`--protection-level=hsm` gives a new Google Cloud KMS key HSM protection, which Anthropic strongly recommends for keys used with Claude's customer-managed encryption keys (CMEK). The Google Cloud console offers the same choice as Protection level HSM. Leaving the flag out of the command produces a software-protected key.

```bash
gcloud kms keys create <your-key-name> \
  --project=<your-project-id> \
  --location=<region> \
  --keyring=<your-keyring-name> \
  --purpose=encryption \
  --protection-level=hsm \
  --labels=anthropic-org-<ORGANIZATION_UUID>=true
```